# Design note: the limits on Claude's access in 1Password for Claude

1Password for Claude lets Claude use stored 1Password logins during browser tasks. It is in beta on paid plans (Pro, Max, Ultra, Team, Enterprise) with Claude Desktop on macOS, needs Claude in Chrome, and is off by default for Team and Enterprise. Three limits define what Claude can reach.

## Limit on visibility

Claude is told which login completed a task. Passwords, one-time codes, and vault contents stay hidden from it. 1Password injects the credential over a secure channel that it operates outside Claude's view, and the password and any one-time code do not enter Claude's context, its memory, or Anthropic's systems. The credentials stay encrypted in 1Password, controlled by the user.

## Limit on duration

Approval is granted one task at a time. Access covers the current task and stops when that task is complete, which means Claude never has standing access to the vault.

## Limit on reach

Agentic Mode is the part of the 1Password browser extension that protects the vault whenever an AI agent controls the browser. As Claude takes over, the extension automatically locks down and hides its interface. Only the logins and one-time codes approved for the current task are usable, and everything else in the vault is out of reach.

This third limit belongs to the extension and does not depend on the integration. Agentic Mode is on by default at the extension level and operates even for someone who has never set up 1Password for Claude. Opening the extension at any moment lets the user verify that Agentic Mode is active or cancel the current task.